**Will clinical-trial-forecast pip-install what it needs, or do I set that up myself?**

You set it up yourself, because the skill installs nothing. The scripts that ship with clinical-trial-forecast, in Anthropic's anthropics/life-sciences repository, use only the Python 3 standard library, so they need no extra packages. The model step is different. That is the phase in which an agent builds the Monte Carlo simulation behind the trial's probability of success, and it needs three packages: numpy, scipy and pandas. Have Python 3 and those three available before you start a run in Claude Science.